**Q: My impression is that the riv2025-long-horizon-coding-agent-demo was aimed at whoever runs it plus a live audience watching. Have I got that right?**

Yes. The ONBOARDING.md of anthropics/riv2025-long-horizon-coding-agent-demo describes exactly two audiences. The first is the operator, the person who configures `PROJECT_NAME`, pushes the Docker image and creates GitHub issues to trigger builds. The second is the attendees of demos, who watch the agent build a real app live. The project was shown at re:Invent 2025.

The operator sets up the system and starts builds but does not write the generated application, because the autonomous agent produces all of that code itself. The repository is now archived and is no longer maintained.